Empty results from the TRES GraphQL query `getStatelessWalletsPositions` are what the TRES Finance plugin's `tres-asset-balance-validation` skill for Claude Code says to expect when no protocol filter is given. The fix is to name the protocol every time, with a value such as "lido", "morphoblue", "merkl", "ethena", "aave-v3", "uniswap-v4", "verse", "sablier", "stakewise", "steer", "quickswap" or "yieldnest". The filter is the `application` parameter, nominally optional but always to be specified:

```graphql
getStatelessWalletsPositions(walletIdentifiers: ["0x..."], platform: ETHEREUM, application: "verse")
```